At the instant a Claude Managed Agents session is created, the agent has not taken a turn. Nothing is in progress to halt, so `user.interrupt` has no target. Likewise no turn exists for a tool result or confirmation to respond to, which rules out `user.tool_result`, `user.custom_tool_result` and `user.tool_confirmation`. For these reasons the API rejects all four types when they appear in the create request's `initial_events` array.